**Q: Why does every trend chart on the morning-plant-pulse dashboard have a table underneath repeating the numbers? Seems redundant. How are the charts drawn, anyway?**

The table exists for verification. In the Claude for Manufacturing plugin, a chart on the morning-plant-pulse Operations Command Center cannot be checked against the figures block, which covers every number on the page, but a table can. So each chart has a table under it listing the same values.

The charts themselves are inline SVG, built in code with the numbers baked in. They use the plugin's house style tokens: `--accent` for the measured series, `--line` for gridlines, and `--warn` for the marker on a partial day.